A data engineer ported her Claude Code mod from the terminal to VS Code, and now her long pipeline status is chopped off and vanishes whenever Claude asks permission to run something.

Both effects come from how the Claude Code VS Code extension panel treats these elements. Toasts and status lines from mods share a single stack directly above the prompt box, and panes join that stack when the panel is narrow. Each mod gets one status line. While a permission request or a dialog is on screen, the whole stack is hidden.

Text is also capped: a status line is cut at 200 characters or two rows, and a toast at 500 characters. She shortens the status to fit and moves the detail into a pane opened with `$.ui.open`.